Before rolling out Claude Desktop to several thousand employees, a site reliability engineer at an insurer asks how often the apps will hit the internal service that hands out their settings, and whether she needs to build her own polling or caching layer.

With a bootstrap server, the self-hosted HTTPS endpoint that returns each user's configuration, the app handles both. Claude Desktop caches the response in memory until the `expiresAt` that the server supplies, or for 1 hour by default. It also re-checks in the background every `configRecheckIntervalMinutes`, which defaults to 10 minutes and accepts values from 2 to 30. Each re-check is a conditional request, so an unchanged configuration costs the server a `304`. To reduce the re-check traffic, she can raise the interval as far as 30 minutes.